**Can I skip the bundle ID when resetting the microphone?**

*Fixing Claude Code voice dictation on my Mac. Looking up an identifier seems fussy. If I run plain `tccutil reset Microphone` from my terminal, it only affects that terminal, right? I'm on a Zoom call while I do this.*

No, and please don't run it during that call. The command works without a bundle ID, but it then strips microphone access from every app on your Mac, Zoom and Slack included. Each of those apps has to request access again the next time you use it, which is why the bare form should never be run mid-call. To touch only your terminal, pass its identifier, for example:

```
tccutil reset Microphone com.apple.Terminal
```